Wei Ling has written three pieces of glue code in her Ruby project: one adapts an MCP server's tools, one logs guesses about prompt cache behaviour, and one stitches partial agent messages into a live preview. She hopes the SDK can replace some of it.

The Anthropic Ruby SDK has additions in all three areas. Version 1.41.0 (2026-05-13) added MCP helpers and support for the cache diagnostics beta. Version 1.56.0 (2026-07-16) added a session delta accumulator helper for `agent.message` previews, which matches her stitching code, and it added support for MCP Tunnels.

Upgrading to 1.56.0 or later brings all four additions. Cache diagnostics did not stay in beta: version 1.74.0 (2026-09-28) reported it as generally available, with `diagnostics` on `Message` and `MessageCreateParams`.